**For an uploaded Claude file I wrote my PHP content block as `['type' => 'file', 'fileID' => $file->id]`. Is that the right shape?**

You have the inner half only. In the Anthropic PHP SDK, a content block pointing at a Claude Files API upload has the type `document`, and the file reference is nested under its `source` key:

```php
['type' => 'document', 'source' => ['type' => 'file', 'fileID' => $file->id]]
```

Three details must match: the outer type is `document`, the source type is `file`, and the ID key is spelled `fileID`. The `$file` variable is what `$client->files->upload()` returned (SDK 0.43.0 or later, no beta header). Put the block in the `content` array of a user message passed to `$client->messages->create()`.